**Listed as supported, rejected anyway**

A level can appear among a Claude model's effort levels and still draw a 400 from the Claude API. Validity depends on two inputs together, the model and the way the request configures thinking, and certain configurations rule out the highest levels. Anyone planning to compare cost across `output_config.effort` values should look at what the application sends and test only the levels permitted alongside it. The field to inspect is `thinking`.